**Making a Claude 3-era response continue from given text**

A developer working with Claude 3-era models who wanted the reply to pick up from words already written had two routes. With the Messages API, ending the input on a message whose role was `assistant` caused the output to carry on from that content. With the Text Completions API, the partial reply went directly into the prompt. The technique is called pre-filling, and this description of it dates from the July 2, 2024 Claude Cookbook guide "Retrieval augmented generation".